A tax preparer leans on Claude heavily in spring and plans to cancel her Claude Max subscription for the quiet summer months. Her account still shows unused limit resets, and she would like to bank them for when she returns in the autumn. Saving them is a gamble. Anthropic can't guarantee that unused limit resets will be available if she resubscribes, so anyone cancelling a Claude Pro, Max, or Ultra plan should use them before the plan ends. Her cancellation takes effect at the end of the current billing period and the paid plan keeps working until then, which gives her the remaining days of that period to use the limit resets she has left.